Writing your own worker is part of hosting Claude Managed Agents sessions yourself on Claude Models on Google Cloud (Anthropic managed). None of the ready-made workers applies, whether from the Go, TypeScript, or Python SDK or from the `ant` CLI. If a session relies on memory stores (beta), move it to a cloud environment, since self-hosted sandboxes (beta) don't support them on this offering. For the sessions that remain, grant your worker the IAM permissions for environments and have it call the Environments Work endpoints directly.